Haruka Forde's team uses Claude Platform on AWS, and its KMS keys sit in a central security account that is separate from the account holding the Workspace. She is deciding what to put in `external_key_id`, the field that links a Workspace to a customer-managed encryption key (CMEK), when she calls the beta Create Workspace endpoint, `POST /v1/organizations/workspaces`. On this platform the value for an AWS KMS key is the key's ARN. The organization's own key also has to be a single-Region key located in the same Region as the Workspace. Because Haruka's key lives outside the Workspace's AWS account, she cannot attach it at creation: such a key can be attached only by updating an active Workspace. She creates the Workspace first and attaches the key afterward, knowing that it then cannot be detached or replaced.